At a wine shop, an online sommelier chat goes quiet for a while whenever it condenses a long conversation about pairings, and customers assume the site has crashed. The silence comes from the regular compaction loop on the Claude API: the app asks Claude for a summary of the history (a compaction request) and holds everything until that response returns.

Background compaction, also known as async compaction, removes the wait. The app starts the on-demand compaction request off the conversation's path and keeps answering the customer using the full, unsummarized history while Claude writes the summary. Once the compaction block arrives, it replaces the messages that the request held. The feature is in beta behind the `compact-2026-09-04` header on select models. The app will have two requests open during that time, and the compaction request counts against rate limits.